**My SSH session in Claude Desktop just died with an error. Where do I even begin?**

Read the message and follow any instructions it gives. That is the first step whenever an SSH session in Claude Desktop fails to connect or stops.

If the message has no instructions, or it appears again after you follow them, look up what it means in the Claude Desktop SSH troubleshooting guide. Search for the error's title, or for the short reason that follows `Connection failed:`. When the message names your machine, swap that name for `<host>` in the search. An error titled `Couldn’t connect to devbox` is searched as `Couldn’t connect to <host>`.